**Troubleshooting: Claude and the Clinical Trial Protocol skill**

These entries cover problems that can arise when a team drafts a clinical trial protocol with Claude.

**The setup seems incomplete.** Check each requirement in turn. The sample Clinical Trial Protocol skill and the Clinical Trials connector, which searches ClinicalTrials.gov, both have to be added. The skill depends on code execution and on web search, so confirm that both are available. If you skipped the skill's README section, review it before using the skill.

**We want the research, but we can't commit to a design yet.** Request Research Only mode when you ask Claude to use the skill. Claude can then give you a summary of its research along with a suggested study design. A full protocol can follow later.

**We can't tell which FDA guidance Claude relied on.** Ask for a link and a quotation for each piece of guidance used, then read the original. Accurate citations don't prove complete coverage: Claude may miss relevant documents. Run your own search of the FDA's guidance as well.

**Our effect size may be too optimistic.** An effect size taken from a small Phase 1 cohort may overstate the true effect. Ask Claude, "How does our power change if the effect is smaller than we assumed?" Power here means the trial's statistical chance of detecting the effect. Have a biostatistician confirm the sample size.

In all of these cases, the protocol draft is not medical, legal or regulatory advice.